Customers of a home-renovation planner often close the browser and return days later. Conversations on Claude Fable 5.2 run cleanly in one sitting, but the first message after a return fails with a 400. The app saves each chat in its own message types and rebuilds the request from the database.

That reload path can trip the preserved-thinking check, under which the Claude API recomputes what preceded each `thinking` block (the `system` prompt, `tools` and earlier messages) and requires a match with its `signature`. A lossy round trip through the app's own types counts as an edit. A preserved-thinking migration treats persistence and resume code, meaning anything that re-reads a conversation from a store and re-renders it, as in scope. Process restarts and deploys are in scope too, because they can also touch `system`, `tools` or `messages` between requests.